The stream-first pattern fixes the order of two calls in Claude Managed Agents: open the session's event stream, then send the user message. The reason is that the stream only delivers events that occur after it opens. In the Ruby SDK this means `stream_events` runs before `send_`, the sending method with the trailing underscore.

```ruby
stream = client.beta.sessions.events.stream_events(session.id)

client.beta.sessions.events.send_(
  session.id,
  events: [{
    type: "user.message",
    content: [{type: "text", text: "Summarize the repo README"}]
  }]
)
```